The admin screen of a landscaping company's proposal tool needs three things: how large each design packet from Claude is, a dated list of everything stored, and a button that removes an outdated packet. The developer was about to track all of this in a separate table.

Files created by Agent Skills in the Claude Messages API are reachable through the Files API, which does more than download. In the Python SDK, `retrieve_metadata` returns fields such as `filename` and `size_bytes`, iterating over `list()` yields all files with `filename` and `created_at`, and `delete` removes one file by ID:

```python
file_info = client.files.retrieve_metadata(file_id=file_id)
print(file_info.filename, file_info.size_bytes)

for file in client.files.list():
    print(file.filename, file.created_at)

client.files.delete(file_id=file_id)
```

The `file_id` is the identifier that the Messages API response returned, inside a code-execution tool result block, when the Skill created the packet.